**Q: A setting I expected isn't in the effective settings list that the Compliance API returned for one organization. So that feature is disabled there, right?**

No, absence doesn't mean "off". In the response from `GET /v1/compliance/organizations/{org_uuid}/settings`, a missing row means "not controllable by this organization's administrators". A setting is omitted for either of two reasons: Anthropic policy controls it, or it isn't available to that organization.

For this reason the set of rows varies from one organization to another, and code shouldn't expect a fixed list. When you store results, keep a distinct state for a missing row. A `boolean` row such as `content_redaction_enabled` would then have three outcomes in your data: `true`, `false`, or not present.